**I launched Claude Code in a subfolder. Where are my approvals saved?**

*I usually start Claude Code deep inside our monorepo. Is there a separate local settings file per folder?*

Normally not. Started from a subdirectory of a git repository, Claude Code reads and writes `.claude/settings.local.json` at the repository root, so a saved approval covers the entire repository. In a worktree, the file at the main checkout's root is used.

The local file stays alongside `.claude/settings.json` instead in these cases:

- You are outside a git repository.
- The repository root is your home directory.
- You are on Windows.
- Your user doesn't own the repository root, or its `.git` or `.claude` entry.

Versions before v2.1.211 saved the file in the directory where Claude Code was started.